**The modular approach of single-cell-rna-qc**

`qc_core.py` and `qc_plotting.py` form the modular approach of the single-cell-rna-qc skill in Anthropic's Bio-Research plugin (anthropics/knowledge-work-plugins). They serve custom workflows: skipping or reordering steps, different thresholds for subsets, conditional logic such as filtering neurons differently from other cells, partial runs with metrics and plots but no filtering, integration into a larger pipeline, and criteria beyond the command-line parameters. Imports work from the `scripts/` directory or after adding `scripts/` to `sys.path`.

```python
import anndata as ad
from qc_core import calculate_qc_metrics, detect_outliers_mad, filter_cells
from qc_plotting import plot_qc_distributions  # Only if visualization needed
```